A network administrator wants to spell out which sites Claude can contact while it works on employees' laptops. His older notes mention a key name that differs from what a colleague uses.

In Claude Desktop on 3P (third-party deployments), the setting is `allowedEgressHosts`, an array of objects available since 1.2581.0. Before version 19.28495.0 it was called `coworkEgressAllowedHosts`, and later versions read either name, which accounts for the mismatch. The list names the hosts that chats, tasks and Code's sandbox may reach. An empty list permits none, and leaving it unset usually permits none.

```json
{"allowedEgressHosts": [{"host": "*.corp.com"}]}
```

He should not treat it as covering all traffic. Web search, models, MCP servers and EDR fall outside it, and a plugin's command-line tools can still reach the hosts that the plugin lists.